**Combining fonts in a Claude-generated frontend**

A display face set against a monospace, a serif beside a geometric sans, and one variable font stretched across its weights all share a trait: strong contrast. That contrast is what makes a font combination interesting in the Claude Cookbook frontend aesthetics guide (October 21, 2025). The guide passes the idea to Claude through its typography-only prompt, a system-prompt addition limited to fonts, under the label "Pairing principle."